**Q: I'm an Owner in our Claude Enterprise org. Where do I make the MCP tunnel? I figured I'd call it "test" and rename it once it works.**

Choose the real name now, because an MCP tunnel's name can't be changed after creation. Once your organization has access to MCP tunnels, go to **Organization settings > Tunnels** in claude.ai (`https://claude.ai/admin-settings/tunnels`), click **Create tunnel**, and enter the name.

Two values on the tunnel's page need copying for the engineer who deploys the tunnel stack. The **Tunnel ID** is the one beginning with `tnl_`. The **Domain** has a form like `abc123.tunnel.anthropic.com`. The engineer needs both when writing the Docker Compose deployment files.